**What `cleanupPeriodDays` deletes in Cowork**

`cleanupPeriodDays` sets the inactivity limit for Cowork (local mode) tasks, which run on a member's computer in Claude Desktop. With the HIPAA configuration applied to a Claude Enterprise organization, Claude Desktop deletes tasks that have been inactive for longer than that number of days. Starred tasks and archived tasks are deleted as well. Running a task counts as activity, and so does opening it. One exception applies: task folders for background sessions that Dispatch created stay on the computer until the administrator deletes them.